**Q: A colleague added a plugin to our Claude Tag Bundle in claude.ai at lunch. My script ran later with the list it had read that morning, and her plugin vanished. Bug?**

That's expected behavior. In the Claude Tag API (beta, Claude Enterprise organizations only), an update replaces the whole plugin list of a Bundle, the object that gives Claude tools in Slack. Every plugin you leave out is removed, including one added in claude.ai after your read. An empty list removes them all.

Read the list fresh, add or leave out the ID you're changing, and send the full result. You don't have to filter out entries that don't load, such as deleted plugins; they can be sent back.